A group direct message in Slack, once Claude's use has set it up in Claude Tag, refuses most modifications through the Claude Tag API (beta, Claude Enterprise only). An update that sends settings gets `400`, and so does attaching a Claude Tag Bundle. A removal request also gets `400`, with no `error_code`, and removes nothing; the recommended handling is to skip it. One change is permitted: detaching a Bundle that a person attached.